A site reliability engineer at a travel company wants a quick look at the roles in his Claude organization from a terminal, before anyone writes real integration code.

One curl command to List RBAC Roles does it. The endpoint belongs to the beta organization API of the Claude API, lists role-based access control roles and is available to Claude Enterprise organizations only. With his key in the `ANTHROPIC_API_KEY` environment variable, he runs:

```bash
curl https://api.anthropic.com/v1/organizations/rbac_roles \
    -H 'anthropic-version: 2026-10-21' \
    -H "Authorization: Bearer $ANTHROPIC_API_KEY"
```

The key travels as a bearer token in the `Authorization` header. The `anthropic-version` header, set here to `2026-10-21`, is optional for this endpoint. A successful 200 response is JSON with the roles in `data`, along with `has_more` and `next_page` for paging.